**My Claude federation rule for a GCP service account matches on the email address only. That's unique, so why would I bother adding the long number?**

An email address can come back attached to a different account. If someone deletes the Google service account and later creates another with the same email, the address alone no longer tells the two apart. The long number is the `sub` claim, the service account's numeric unique ID, and Google never reuses it. Pinning `sub` is what protects your rule in that scenario.

For Claude API Workload Identity Federation on Google Cloud, match both claims: `sub` for the ID and `email` for the readable address. Inside the rule's `match` block:

```json
"claims": {
  "sub": "104892101234567890123",
  "email": "inference-worker@my-project.iam.gserviceaccount.com"
}
```